**Legacy ZDR and the move to Claude Fable 5.2**

Legacy zero data retention (Legacy ZDR) is an arrangement under which Claude Opus 5 is available. Claude Fable 5.2 requires 30-day data retention and isn't offered under Legacy ZDR unless Anthropic expressly authorizes it. An organization with this arrangement therefore begins its migration from Claude Opus 5 to Claude Fable 5.2 with retention, ahead of any other step. It has two routes: enable 30-day retention for the workspace, or confirm eligibility with its Anthropic account team.